**Q: As an admin, can I restrict which hosts Claude Code connects to when it listens to WebSocket feeds?**

Two settings apply to WebSocket watches started with the Monitor tool. Claude Code denies any host listed in `sandbox.network.deniedDomains`, which works as a blocklist. For the stricter approach, set `allowManagedDomainsOnly` in managed settings, and Claude Code denies any host outside the managed allowlist.

Both come on top of the built-in check that denies URLs pointing at private, link-local, or cloud-metadata addresses. That check has a gap behind a proxy: Claude Code doesn't check the address the proxy finds, so the proxy has to block those addresses.